**I keep several Claude Code session windows open in Claude Desktop and avoid quitting because I'd have to reopen them all. Is that still necessary?**

That habit is out of date. Claude Desktop v1.26832.0, released on 2026-08-06, added session-window restore for Code. Any Claude Code session windows that are open at the moment you quit reopen the next time you launch the app. For example, if you quit with three session windows open, those three windows come back at the next launch. Restore applies to windows that were open at quit, so leave open the ones you want to see again.